# Worked example: deltas and snapshots in Ruby streaming events

Several streaming events in the Anthropic Ruby SDK pair two values: the newest piece, and a snapshot of everything accumulated so far. This example traces them on a `MessageStream` from `client.messages.stream`, held in `stream`.

```ruby
stream.each do |event|
  case event
  when Anthropic::Streaming::TextEvent
    puts("text delta #{event.text.inspect}, so far #{event.snapshot.inspect}")
  when Anthropic::Streaming::InputJsonEvent
    puts("json delta #{event.partial_json.inspect}, so far #{event.snapshot.inspect}")
  when Anthropic::Streaming::ContentBlockStopEvent
    puts("finished block #{event.content_block}")
  end
end
```

**Text.** Suppose `"Hello,"` has arrived and the API now sends a text `content_block_delta` event containing `" there"`. The SDK yields a `TextEvent` in which `event.text` is `" there"` and `event.snapshot` is `"Hello, there"`.

**JSON.** A JSON `content_block_delta` event produces an `InputJsonEvent`. The delta has a different name here, `event.partial_json`, with a value such as `' there"'`. The matching `event.snapshot` reads `'{"message": "Hello, there"'`. That sample has no closing brace, because the snapshot holds only the JSON received up to that point.

**Citations.** The `CitationEvent` follows the same pattern with objects in place of strings. `event.citation` is one `Citation`, and `event.snapshot` is an `Array[Citation]` that includes every citation accumulated so far.

**Finished blocks.** Once a full `ContentBlock` object has been accumulated, the SDK yields a `ContentBlockStopEvent`, and `event.content_block` holds the block.

The `case` above covers only some events. The types that the SDK documents are those it extends, and the complete list of events returned by the API is longer.